**What to save the moment a Claude batch is submitted from Rust**

Checking on a batch, reading its output and canceling it all require knowing which batch is meant, and those steps may come many hours after submission: Claude's Message Batches API can need up to 24 hours for a batch. The value to store in Anthropic Rust SDK code is `batch.id`, available as soon as `let mut batch = batches.create(requests).await?;` returns. Each follow-up call borrows it:

```rust
batches.retrieve(&batch.id).await?; // current state
batches.results(&batch.id).await?;  // output, once ended
batches.cancel(&batch.id).await?;   // cancel the batch
```